Campers chatting with a campsite's PHP booking assistant always name a town when they ask about the weather, but only some mention Celsius or Fahrenheit. The developer wants the town to be mandatory, the unit skippable, and the unit limited to those two words.

For the PHP SDK's tool runner (beta), the helper that runs tools when Claude calls them, both rules are written in the JSON schema inside the `definition` of a `BetaRunnableTool`. A parameter left out of the `required` list is optional. An `enum` entry sets the allowed values.

```php
$getWeather = new BetaRunnableTool(
    definition: [
        'name' => 'get_weather',
        'description' => 'Get the current weather in a given location.',
        'input_schema' => [
            'type' => 'object',
            'properties' => [
                'location' => ['type' => 'string'],
                'unit' => ['type' => 'string', 'enum' => ['celsius', 'fahrenheit']],
            ],
            'required' => ['location'],
        ],
    ],
    run: fn (array $input): string => json_encode(['temperature' => '20°C']),
);
```

This `get_weather` tool requires only `location`, while `unit` may be absent.